**Q: When a reliable client misses a due date, shouldn't the first line of the reminder make clear they're at fault?**

Not according to the gentle-reminder example in the invoice-chase skill of Anthropic's Small Business plugin. For a customer with a good payment history, the example credits its email with working because it opens by assuming an oversight and does not accuse anyone. It also gives the customer an easy out. The sample email says: "I know things get busy — if it's already on its way, please disregard!" This advice belongs to the example's `good-payer` scenario, a customer who paid all five earlier invoices on time and is now 18 days late on one.